# Version control on Claude Code self-hosted runners

A self-hosted runner is the process that executes Claude Code cloud sessions on your infrastructure. The feature is in public beta on Team and Enterprise plans. Each session is a child process that, by default, runs the same binary as the runner, with auto-update switched off by the runner. The version a session sees is the one installed on the host or built into the image, and an update on the host applies at the runner's next start.

There is one exception. When `--exec-path` or a `command` hook launches a different Claude Code binary, sessions take that binary's version, and it needs its own update each time the runner gets one.

Pinning holds a fleet on one version. Build the image with a pinned version, or on a bare host install a specific version and disable auto-updates. The pinned version must support every model that sessions use; the 5.6 models need v2.1.354 or later. Otherwise the server rejects those requests with "Claude Code does not support this model" and states the minimum version.

Upgrades start with reading the changelog entries between the current and target versions. A fixed fleet, meaning a static set of runner replicas, then needs the newer version installed or the image rebuilt, followed by a restart. On-demand runners, which the `spawn-runner` hook boots, are upgraded by changing the image that the hook starts. Each new runner gets the new version. A runner that's already up, including a standby started by `--min-idle`, keeps its version until it exits and must not be restarted, since its work order is single-use.

Plugin marketplaces also stay fixed by default. Setting `FORCE_AUTOUPDATE_PLUGINS=1` in the runner's environment lets plugins auto-update while the binary remains pinned.